A nightly cleanup job at a university lab sometimes times out halfway and gets rerun. Hana, who maintains it, has been keeping a text file of which automated accounts were already taken out of which workspaces, so that a rerun will not trip over finished work.

She can drop the file. In the Claude API, removing a service account from a workspace through Delete Service Account Workspace Member (`DELETE /v1/organizations/workspaces/{workspace_id}/service_accounts/{service_account_id}`) is idempotent, meaning that repeating it is safe: the call returns 200 even if the membership was already removed. Her job can resend every delete, using an OAuth access token with the `org:admin` scope.

Two exceptions still need handling. Archived workspaces return 400, and a delete against the implicit default-workspace membership returns 200 while that membership persists.